Your own script can take over each work item that a self-hosted Claude Managed Agents (beta) poller claims. Such a script reads the work item as JSON from standard input and finds session details in environment variables:

```bash
#!/bin/bash
work_item_json=$(cat)
echo "Session: $ANTHROPIC_SESSION_ID"
```

To register the script, give its path to the `--on-work` flag of the `ant` CLI command `ant beta:worker poll`. With that flag set, the poller stops running tools in process and calls the script.